**Subject check for a Claude Tag authorization server**

The subject check limits an authorization server connected through Claude Tag's federated agent access to your own agents. The server should accept only your agents' full subjects. At minimum it must require the **Subject prefix** shown in the **Connect an authorization server** dialog, `wimse://identity.anthropic.com/org/<your organization ID>/agent/`; pinning the `iss` and `tenant` claims is the same check. The console's connection check doesn't run for token endpoints, so nothing tests this rule for you.